To be guided through building a Claude Code plugin, from discovery, planning and design on to implementation, validation, testing and documentation, a developer can start a guided workflow that has 8 phases. The workflow belongs to the Plugin Developer Toolkit, whose marketplace identifier is plugin-dev, and it begins when the developer runs this command:

```
/plugin-dev:create-plugin
```